**Which connectors can skip Claude's link confirmation**

A developer running an MCP App through a custom connector or a locally configured server cannot set up an allowlist of links that open without confirmation, so Claude's **Open external link** modal stays in place for that app's web links. Declaring trusted destinations for `ui/open-link` requests, so that they open right away after a user gesture, is available only to connectors published in the Connectors Directory.